The **Auto-fix** toggle on a Claude Code cloud session is the control for auto-fix, which has that session watch a GitHub pull request. It is unavailable in any repository where PR Steward, the Claude Code feature that watches GitHub pull requests, works on your pull requests. If you want auto-fix in such a repository, you have to turn PR Steward off for yourself first.